Whichever Claude model handled a Messages API request, the status of tooling for its Safety Cases is the same: beta, for all models. That holds on Claude Models on Google Cloud (Anthropic managed), on Claude Platform on AWS, and on the Claude API. The interface in question, which lets a team's own tools list, read and respond to cases from Anthropic over HTTP, is the Safety Cases API.